Priya maintains the infrastructure code for a tutoring startup. Before the team points its maths helper at a different Claude model, she wants her configuration to tell her whether that model can think before answering, and in which ways.

The `anthropic_models` data source in the Anthropic Terraform provider, which is in public beta, lists models under `items`. Each item describes its thinking support under `capabilities.thinking`, which has two read-only attributes. `supported` is a Boolean that says whether the model supports the capability. `types` holds the supported thinking type configurations.

```hcl
data "anthropic_models" "all" {}

output "thinking_support" {
  value = {
    for m in data.anthropic_models.all.items :
    m.id => m.capabilities.thinking.supported
  }
}
```

Both attributes are read-only, so Priya reads them and cannot set them. She checks `supported` for the overall answer and then opens `types` for the detail.